**Q: We deployed all four recommended managed keys for Claude Code. Is every session now guaranteed to run under our HIPAA configuration?**

No. The four keys for a HIPAA-ready Claude Enterprise organization are `forceLoginMethod`, `forceLoginOrgUUID`, `allowedProviders`, and `cleanupPeriodDays`:

```json
{
  "forceLoginMethod": "claudeai",
  "forceLoginOrgUUID": "xxxxxxxx-xxxx-xxxx-xxxx-xxxxxxxxxxxx",
  "allowedProviders": ["anthropic"],
  "cleanupPeriodDays": 30
}
```

Even with these deployed, some sessions can still run without the HIPAA configuration. Claude Console sign-ins and federation credentials are examples, and versions older than v2.1.285 ignore `allowedProviders`.

If your organization also uses server-managed settings, have an Owner add the same keys there. To learn whether your Business Associate Agreement (BAA) covers a session that runs without the configuration, read the support article "Unified Claude Coverage for HIPAA customers" at https://support.claude.com/en/articles/17318731.